The Expo plugin is an entry in the Claude plugin marketplace on claude.com. Its listing describes it as "Official Expo skills for building, deploying, upgrading, and debugging React Native apps with Expo." That description names four activities (building, deploying, upgrading and debugging), and all four apply to React Native apps made with Expo.